**Troubleshooting Claude Tag channel removal**

These entries cover the Remove Slack Channel operation of the Claude Tag API, which is in beta and limited to Claude Enterprise organizations.

**The removal request returns `400`.**
Consult the channel removal rules. One thing worth confirming is whether Claude is still on in the channel, since the API usually declines to remove a channel in that state in order to protect channels in use. Find the channel's `slch_` ID, set `enabled` to `false` (`Enabled` for C# and Go), and try again.

**The `enabled` setting can't be changed.**
Under a restricted compliance configuration, zero data retention being one, that setting is locked. Skip the step: removal goes through even with Claude on, and the `slch_` ID is all you need.

**Requests with the channel's ID return `404`.**
After a removal this is expected. Settings and Bundle attachments disappear straight away, and the remaining data is deleted in the background.

**Claude answered in a channel that was removed.**
The removed channel lost its own settings and now takes its on or off state by inheritance, for instance from its Slack workspace. With an inherited value of on, a mention brings an answer and registers the channel again. It gets a new ID, has no settings of its own, and recovers none of the deleted memory. To keep Claude out, turn it off in the channel's settings and leave the channel in place.

**Some data still exists.**
Removal can leave behind workspace notes Claude saved from the channel, files on self-hosted runners, some restarted or expired sessions with their transcripts, artifacts that a person now owns or that predate the channel's current ID, and the memory and other data of a channel shared across an Enterprise Grid.